**Saving the images inside a PDF as files**

One command extracts all the images from a PDF into numbered files: `pdfimages -j input.pdf output_prefix`. The last argument sets the start of each file name, so the results appear as `output_prefix-000.jpg`, then `output_prefix-001.jpg`, continuing in sequence. The program behind this is `pdfimages`, part of poppler-utils. It is the method for image extraction shown in the `pdf` skill of the research-agent demo, which lives in Anthropic's claude-agent-sdk-demos GitHub repository.